A university lab runs its sample-tracking server on a network segment that has only IPv6 addresses. A researcher wants an agent to reach it and has been studying the tunnel's outbound firewall ranges, hoping that they show which address families work for the lab server.

She is looking at the wrong hop. MCP tunnels on Claude Platform (research preview) involve separate connections. One runs from cloudflared out to the tunnel edge, and the egress range in the tunnel's network requirements describes that one. Another runs from the proxy to the upstream MCP server, here the sample tracker, and only IPv4 is supported for it.

The lab server therefore needs an IPv4 address that the proxy can dial. By default that address must also fall within the RFC1918 private ranges `10.0.0.0/8`, `172.16.0.0/12` or `192.168.0.0/16`, which the proxy enforces for SSRF (server-side request forgery) protection.